The text watermark carried by output from Anthropic's supported Claude models asks nothing new of most integrations: requests and response handling stay the same. One exception concerns developers who rely on the watermark and set the sampling parameters `temperature`, `top_p`, or `top_k`. They should omit those parameters on Claude Opus 4.6, Claude Sonnet 4.6, Claude Opus 4.5, Claude Sonnet 4.5, Claude Haiku 4.5, and Claude Opus 3 (model access on request), since a non-default value might leave the output unmarked.